After an upgrade to Claude Opus 5.6, an invoice-sorting service starts failing with 400 errors. The old code switched reasoning off by sending this in each Messages API request:

```json
{"thinking": {"type": "disabled"}}
```

Claude Opus 5.6 rejects that value. It belongs to a group of ten models that treat these settings alike: Claude Fable 5.2, Fable 5.1, Fable 5, Mythos 5.2, Mythos 5.1, Mythos 5, Opus 5.6, Opus 5.5, Sonnet 5.6 and Sonnet 5.5. Each one returns a 400 error for `"disabled"` and also for `"enabled"`, the deprecated type with a token budget.

On all ten, leaving the `thinking` field out gives adaptive thinking, where Claude determines whether and how much to think. The fix for the invoice service is to remove the field or send `{"type": "adaptive"}`. If cost is the worry, lowering effort at `output_config.effort` scales down the whole response, thinking included.